Help desk staff at a university keep getting the same question from new users: what are the two rating buttons under each answer for? The team doesn't run any feedback program and would prefer a plainer reply area.

`rateChatsEnabled` handles it. Claude Desktop v20.10192.0, dated 2026-12-29, added this setting for third-party (3P) deployments. Setting it to `false` removed the Good response and Bad response buttons under Claude's replies. The change did not switch off the rest of the reporting: the organization's telemetry collector still got the app's other events. The university's administrator can set `rateChatsEnabled` to `false`, see the two buttons disappear for users, and keep receiving the remaining Claude Desktop events in the collector.